**`refusal`, `schema_enforcement_failed` and `pause_turn` with eager tool input**

Each of these Claude API `stop_reason` values rules out running a tool when input was streamed with `eager_input_streaming`, because any stop other than `tool_use` can leave a tool call incomplete.

| `stop_reason` | Client action |
| --- | --- |
| `refusal` | Stop |
| `schema_enforcement_failed` | Stop |
| `pause_turn` | Continue the turn without running any tools |